An IT administrator at a logistics firm, Kwame, is asked whether the company's developers can run Claude coding jobs in the cloud on their current plan. A colleague remembers the feature as a preview limited to two plans.

That memory is out of date. On September 23, 2026, Anthropic added an update to its Claude Code on the web announcement. It said that cloud sessions, previously known as Claude Code on the web, were generally available for Pro, Max, Ultra, and Team users. Enterprise users were included under a condition: they needed premium seats or Chat + Claude Code seats.

If Kwame's firm is on Team, its users fall within that list. If it is on Enterprise, he has to check which seat type each developer holds. He should also look for the newer name, cloud sessions.